A language migration needs tests that can judge parity between old and new code. In Anthropic's Claude Code Migration Kit, an existing suite qualifies as that judge if it already exercises the public surface or is already written in a third language, and it is simply carried into Step 6. More commonly, according to the kit, the feasibility report's call #3 finds too few public-surface tests. Only then is an extra prompt inserted between the feasibility gate's "migrate" sign-off and Step 1: "00b — Judge setup", stored as `prompts/00b-judge-setup.md` in anthropics/code-migration-kit-with-claude-code.